# Code review: discovering Agent Skills with the Python SDK

A teammate building a reporting tool on the Claude API submitted this snippet, where `client` is a Python SDK client created earlier in the script:

```python
# List Anthropic-managed Skills
skills = client.skills.list(source="anthropic")

for skill in skills.data:
    print(f"{skill.id}: {skill.display_name}")
```

**The call is correct.** Passing `source="anthropic"` to the Skills API lists the Skills that Anthropic manages, and the entries are in `skills.data`. Expect `pptx`, `xlsx`, `docx`, and `pdf`.

**The pull request description overstates the result.** It says the call "fetches the Skill instructions." What comes back is metadata, meaning a name and a description per Skill. This matches the first level of progressive disclosure: metadata is loaded at startup so Claude can tell which Skills exist, while the full instructions stay unloaded for now. Please reword the description.

**The planned mapping fits.** Pre-built Skills supply specialized expertise for document creation, data analysis, and file processing, which is what this tool needs. Use `xlsx` to build and analyze the sales spreadsheet, `pptx` to create and edit the slide deck, `docx` to write and revise the summary document, and `pdf` to generate the PDF version.

**One follow-up.** The ticket also mentions our team's own forecasting method. That is domain-specific expertise, so it is a candidate for a custom Skill. The Agent Skills Cookbook shows examples of how to build one.